**All traffic leaves from two known addresses**

Consider a company whose calls to the first-party Claude API, including those for Claude Managed Agents (beta), always originate from two fixed public IP addresses it controls. This company can consider restricting requests to those addresses. The step is optional, and it carries a risk: a third address that was overlooked can end up locked out. If the company goes ahead, an organization admin configures the organization's IP allowlist.